A backend lead at a logistics firm wants to shrink the amount of her service's code that an attacker could touch, and she wonders whether doing so would also cover her team's bug hunting. The Claude Security plugin for Claude Code offers an attack surface analysis for the first goal. It follows the method in Anthropic's research post "Using Claude to reduce the attack surface of code", and it applies that method by reading the code. The method's checks that build and run the code are left out.

Her second hope is not met: the analysis does not hunt for vulnerabilities, so it does not replace a Claude Security scan. A scan is the plugin's hunt for bugs across every component, and she still needs one to learn which bugs are in the code.